**We're comparing AI models for our own team. Why did Charm Industrial land on Claude, and did it look at alternatives?**

The carbon removal company did evaluate multiple AI models first. It chose Claude for what Kevin Niparko, Charm Industrial's Head of Product, called "the optimal balance of intelligence and speed." He explained: "Claude delivers exactly what we need—high intelligence that consistently provides accurate answers without the long wait times we've seen with other models." That comparison is Niparko's account of Charm's own experience, as reported in Anthropic's case study. The case study adds that the balance proved critical for Charm's varied uses, which range from analyzing complex geological surveys to generating code for system migrations.